# True or false: prompt caching and history edits on the Claude API

**"Start with hand-placed cache breakpoints."** False. When the same system prompt and tools are billed on every call, automatic prompt caching comes first. An explicit breakpoint on the static prefix follows when many independent conversations share that prefix or its layers change at different rates.

**"Today's date can stay at the top of the system prompt."** False. Anything dynamic above the breakpoint, automatic or explicit, works against the cache. Such content belongs in the user turn.

**"The 1-hour TTL covers any quiet period."** False. That longer time to live, or a keep-alive, is for gaps past five minutes, and a 1-hour TTL does not reach calls that are hours apart.

**"Cache misses among concurrent batch requests reveal a cache breaker."** False. Those misses are not breakers, and a cache that already reads well needs no changes.

**"Server-side context editing leaves the cache intact."** False. Context editing and compaction help when bulky results pile up across a long agent loop, but every edit breaks the cache from that point on. Skip them for short loops, or when the cleared content is still needed.

**"Pruning history in the client has a risk beyond the cache."** True. A client-side prune at natural boundaries is an alternative to the server-side features, and it also breaks the cache from the edit onward. In addition, on models that run the preserved-thinking check, a client-side edit of earlier turns invalidates later thinking, so the prune must be gated for those models.